Whether an Azure workload sends v1.0 or v2.0 tokens to the Claude API depends on its audience app registration in Microsoft Entra. A registration configured with `api.requestedAccessTokenVersion: 2` yields v2.0, while one that never set `requestedAccessTokenVersion` yields v1.0, a situation that can come up when an older registration is put back to use. The answer affects the issuer URL and federation rule you configure for Workload Identity Federation. To settle it, decode one token and look at its `ver` claim, where `1.0` marks the older version.